Request headers are an unreliable basis for a public URL once an MCP server is reached through a Claude Enterprise MCP tunnel. The proxy strips `X-Forwarded-*`, `Forwarded` and similar headers without replacing them, and the `Host` value names the route's internal host and port. A server that assembles its public address from those inputs has to be told the address directly. In the server's configuration, set the tunnel hostname. On research preview tunnels this guidance covers release 3.0.0 and later.